Open the findings, read one and examine its evidence, pause the agent if it should be stopped first, apply the fix, then bring existing sessions up to date. That sequence lets an administrator in Claude Managed Agents understand an incident and prevent a repeat. The optional pause permanently costs the agent's sessions their sandboxes. Together these steps make up the investigation of an agent flagged by risk detection.